# Programs and the meaning of `null` on a user profile

Platforms use the Claude API's beta User Profiles API to register their end customers, so that each request can name who it's for. Part of what a profile carries is its standing in programs. A program is a set of capabilities or exemptions that Anthropic approves for the entity the profile represents. The `BetaUserProfilePrograms` object holds that standing, program by program. Since Anthropic may introduce further programs, a caller should ignore any key it does not recognize.

Status within a program is expressed by `BetaUserProfileProgramStatus`, whose values are `active`, `pending` and `rejected`. Their meaning is defined per program, in that program's `status` field. In Enterprise Frontier Safeguards, for instance, `active` means Anthropic has approved the entity for the program, and it does not mean that any one feature is approved.

A program can also read `null`, which has three possible causes. The profile may have no status in that program, the caller's organization may not be entitled to read programs, or the particular response may not report that program. Retrieving the profile reports every program, which removes the third cause.

In `BetaUserProfileExternalUserDetails`, `null` means something simpler. That object describes the entity in the platform's own terms, and Anthropic does not verify what it contains. All of its fields are always present, and each one stays `null` until the platform supplies a value for it.